An engineering manager hears that an agent will be writing fixes for his team's production errors and asks two things. Does a person still look at the code before it ships? And what marks the error as resolved afterward?

In the sentry-autofix quickstart from anthropics/claude-quickstarts, where a Claude Managed Agents session fixes Sentry errors, the agent's work ends at a pull request. A human reviews it and merges it. The pull request carries a `Fixes` line with the Sentry issue's short ID, and the README's example reads:

```
Fixes SHOP-1A
```

Merging alone does not resolve the issue. Sentry resolves it when a release contains the merge commit. So the manager's sequence is: the agent opens the pull request, a teammate reviews and merges, and the issue closes once a release includes that commit.